# How to sync a plugin marketplace from github.com to your claude.ai organization

These steps are for an Owner who wants to distribute the organization's plugins from a private or internal repository on github.com. That repository is the marketplace, and organization sync reads it through the Claude GitHub App.

1. Open **Organization settings** and go to **Plugins & skills** or **Plugins**.
2. Start the dialog. On **Plugins & skills**, select **Add**, then **Sync from GitHub**. On **Plugins**, select **Add plugins**, then **Sync from GitHub**.
3. If **Connect to GitHub** appears, select it and authorize. GitHub sends you back to the dialog.
4. Pick the repository by searching for it or by typing it in the form `owner/repo`. Private and internal repositories are listed.
5. When the repository isn't listed, select the **Install the Claude GitHub App** link at the bottom of the list. An empty list shows an install button there instead. Grant the app access to the repository on GitHub, then come back to the dialog.
6. Check that **Sync automatically** is on. The marketplace will then sync on each push to the default branch, and you don't have to set up a webhook, because Claude creates it on the repository.
7. Set **Default access**. This is the availability that the marketplace's plugins start with.
8. Select **Create**.

The marketplace's page opens next. **Last synced** reads **Syncing...** until the first sync is done. If the dialog instead reports **The Claude GitHub App is not installed on** the repository, grant the app access to that repository on GitHub and try again.